Beatrix, who owns a bakery and plans her menus with Claude, already gets plenty of unwanted sales calls. Before showing her passport to confirm who she is, she wants to know whether advertisers could end up with her details.

They do not. Data from identity verification on Claude stays between the user, Anthropic, and Anthropic's fraud prevention partners. It is never shared with third parties for marketing, for advertising, or for any purpose unrelated to verification and compliance.

One exception exists: the data can go further where Anthropic is legally required to respond to valid legal processes. Outside that case, nobody beyond Beatrix, Anthropic, and those partners receives it, and the partners are contractually limited to using it to provide and support verification and fraud prevention.